**Getting alerted when Claude Code needs you**

Someone working in another window may want an alert in two situations: when Claude needs permission to use a tool, and when Claude has sat waiting for input for 60 seconds or more. Claude Code Notification hooks cover both through matchers, which filter notifications by type. The hooks reference of the claude-automation-recommender skill (claude-code-setup plugin) names `permission_prompt` for the tool-permission case and `idle_prompt` for the 60+ second wait. Its example entry for the wait, placed in the `Notification` array, is:

```json
{
  "matcher": "idle_prompt",
  "hooks": [
    {
      "type": "command",
      "command": "osascript -e 'display notification \"Claude is waiting\" with title \"Claude Code\"'"
    }
  ]
}
```